A procurement lead at a clinic network asks whether a model other than the strongest would be good enough to read her supplier contracts. The contracts skill of Anthropic's Claude for Healthcare plugin publishes a measurement for the model its README calls sonnet. Sonnet scored 84% on paraphrase recall, the test of facts written in disguised vocabulary, and 87% on chain resolution in family mode, where an agreement and its amendments go into one extraction call. It took 565 seconds for the 500-document sweep on the single test machine, and 9% of documents needed rescue. Reader agents, which handle documents the direct sweep could not finish, recovered the paraphrase gap, with 96% measured. That recovery cost about 4× the wall-clock time, so she trades waiting time for the recall.